**I added a team Google Doc to a Claude chat last week. Is Claude stuck with last week's copy? And what if the owner removes me from the doc later?**

Claude isn't limited to a snapshot. A Google Doc added to a chat through the Google Drive connector continues to sync, so Claude works with the most up-to-date version in Drive. If you lose access to the document, you can no longer view its contents in the conversations where you added it earlier. The document preview is removed from those chats, while the conversation history itself is maintained.